A regional sales manager at a freight brokerage, Devon, has information spread across a customer database, an inbox, a calendar and a team chat. He wonders whether Claude can do sales work from those systems, or whether his reps would have to move everything somewhere new.

The Sales plugin in the Claude marketplace is described as working with the CRM (customer relationship management system), email, calendar and chat tools that a team already uses. With them it preps calls, summarizes and follows up, researches accounts, reviews deals and pipeline, and writes the forecast. Uploaded files are the other accepted input, so a rep on Devon's team can provide a file instead of drawing on those tools. The plugin's page is claude.com/marketplace/plugins/sales.